While writing a container image for her game studio's build cluster, Mei spends an afternoon hunting for a separate proxy executable to copy in. She also plans to send downloads to the top of a scratch volume.

Both plans miss how the self-hosted Agent Proxy (public beta), the proxy that Claude Code runners and sessions go through, starts in a Kubernetes pod. The image contains Claude Code v2.1.352 or later, not the proxy's binary. At start, the `run` command (`claude self-hosted-agent-proxy run`) downloads the proxy binary into `$XDG_DATA_HOME`.

That download location has a restriction: `run` refuses a folder on that path that another user can write. The top folder of an `emptyDir` volume is one such folder, so Mei can't use it. She installs a recent enough Claude Code and keeps every folder on the `$XDG_DATA_HOME` path unwritable by other users.